Every two minutes, a cron job at a veterinary-records company asks Claude Managed Agents whether anything has happened to its environments or memory stores. Nearly every check finds nothing new, and a real change can sit unnoticed until the next run.

Webhooks replace this loop. A webhook is a notification that the platform sends to the application when an event occurs, so the application doesn't have to keep asking. On July 22, 2026, webhooks for Claude Managed Agents were extended to the lifecycle of environments and memory stores. The release added four event types in the `environment.*` family and three in the `memory_store.*` family.

The company can have its webhook handler act on those seven event types and retire the cron job, because lifecycle changes to environments and memory stores can be handled without polling.